**`repl` blocks hold Claude Science's connector calls**

`repl` runs the code from which Claude Science reaches connectors (MCP servers), so a Compliance API local session transcript for that product (Claude Enterprise) contains no block named for a connector. The call is part of the code in the `repl` `tool_use` block's `input`, for example `host.mcp("<server>", "<tool>", ...)`; parse that string and match on the code. Request the transcript with `tool_use_input_max_bytes=-1`, or the 10,000-byte default may end the input before the call. The matching `tool_result` shows connector output only if the code printed it.